**Decision record: token limits for an unattended Claude summarization loop**

**Context.** An overnight job uses the Claude API to summarize document sets in a multi-call loop. A small share of tasks takes far longer than the rest.

**Diagnosis.** Limits, retries and hedges are all candidates for slow-tail tasks, and the choice among them depends on the cause. We examined the slow tasks before selecting anything and found that their replies ran long, which points to a limit on tokens.

**Decision.** Use both token limits.

- `max_tokens` acts as the stop. The API enforces it, it covers one response at a time, and the model cannot see it.
- A task budget acts as the signal. It spans every request in the loop, the model sees the count, and nothing forces compliance.

**How the values are set.** Each value goes above what healthy tasks consume. For every candidate value, we first count the recorded tasks it would have ended, then count how many of those had produced a correct answer. A candidate that would have ended many correct tasks is too low.

**Rejected: picking round numbers without the replay.** That approach gives no view of how many good answers the limit would remove.

**Consequences.** Neither limit is free. The visible budget presses the model to finish, which can lower quality. Each time the stop fires, an answer is lost. Both effects are measured on the eval, our scored set of representative tasks, before the change ships.